# A designer and an engineer plan a registration screen

Mara, a designer, and Tomas, an engineer, are adding Claude sign-in to a language-learning app with Claude Platform OAuth.

**Mara:** My mockup has the Claude button alone in the page footer. Is that a good spot?

**Tomas:** Move it up. The Claude sign-in button belongs next to our other sign-in options, so it should join the group in the middle of the screen.

**Mara:** Fine. The label bothers me too. This screen is for new users, and "Sign in with Claude" sounds like they already have an account with us.

**Tomas:** We have alternatives. The sign-in button can carry any of six phrases. Four of them end the same way: "Sign in with Claude", "Sign up with Claude", "Continue with Claude", and "Log in with Claude". The other two are "Link your Claude account" and "Link your Claude identity".

**Mara:** "Sign up with Claude" suits registration. If we merge registration and login into one screen later, I would switch to "Continue with Claude".

**Tomas:** Both are on the list, so either works.

**Mara:** Can we announce it to all users next week?

**Tomas:** We should discuss that with the product lead first. Claude Platform OAuth is a Beta Service, which is Anthropic's term for prerelease software, and it might not be suitable for production use. During the beta, the endpoints, the parameters, and the behavior can all change.

**Mara:** What agreement covers it?

**Tomas:** Anthropic provides it under our agreement with them, such as the Commercial Terms of Service, together with the Service Specific Terms.